**How to receive and display a participant's video with the Zoom Video SDK on Linux**

Linux has no Canvas API in the Zoom Video SDK, according to the Zoom plugin's guide in Anthropic's knowledge-work-plugins repository. An app must take YUV420 frames from the Raw Data Pipe and render them itself. The guide's receive pattern has two steps.

**1. Write a delegate.** Derive a C++ class from `IZoomVideoSDKRawDataPipeDelegate` and override two callbacks. `onRawDataFrameReceived` runs for each frame, and `onRawDataStatusChanged` reports state, with `RawData_On` meaning that video has started.

```cpp
class VideoRenderer : public IZoomVideoSDKRawDataPipeDelegate {
public:
    void onRawDataFrameReceived(YUVRawDataI420* data) override {
        int width = data->GetStreamWidth();
        int height = data->GetStreamHeight();

        char* yBuffer = data->GetYBuffer();
        char* uBuffer = data->GetUBuffer();
        char* vBuffer = data->GetVBuffer();

        unsigned char* rgbBuffer = ConvertYUVToRGB(yBuffer, uBuffer, vBuffer, width, height);
        RenderFrame(rgbBuffer, width, height);
    }

    void onRawDataStatusChanged(RawDataStatus status) override {
        if (status == RawData_On) {
            printf("Video started\n");
        } else {
            printf("Video stopped\n");
        }
    }
};
```

The `YUVRawDataI420` argument supplies the frame's dimensions and its three planes. `ConvertYUVToRGB` and `RenderFrame` stand for the app's own work: converting to RGB, then drawing with Qt, GTK, SDL or OpenGL.

**2. Subscribe.** Take the `IZoomVideoSDKUser` obtained from a callback, ask it for its video pipe, and pass a resolution and the delegate to `subscribe`.

```cpp
IZoomVideoSDKUser* user = /* from callback */;
IZoomVideoSDKRawDataPipe* pipe = user->GetVideoPipe();
pipe->subscribe(ZoomVideoSDKResolution_720P, new VideoRenderer());
```

Here `GetVideoPipe()` returns an `IZoomVideoSDKRawDataPipe*`, and the guide's example requests `ZoomVideoSDKResolution_720P`.